`granular-scopes.md` is a reference file in the OAuth skill of the Zoom plugin, a partner-built Claude plugin in Anthropic's `knowledge-work-plugins` GitHub repository. Its full path is `partner-built/zoom-plugin/skills/oauth/references/granular-scopes.md`. The file pairs Zoom API endpoints with their granular OAuth scopes in two-column tables grouped by product, and it credits `developers.zoom.us/docs/integrations/oauth-scopes-granular/` as its origin. A typical row looks like this:

```
| [Add a location] | `zoom_rooms:write:location:admin` |
```